A systems administrator runs tightly tuned Linux machines for a research group. After an update, Claude Code starts on most of them but not on a few, and she needs a short list of things to check.

Claude Code 2.1.339 (December 7, 2026) changed what it needs to start on Linux. It may fail to start in three situations:

- The system has `vm.overcommit_memory=2`.
- `ulimit -d` is set to certain values under 7 GB. Some values in that range cause trouble, not necessarily all.
- It runs as x64 under Rosetta with Rosetta's cache on.

She can compare the failing machines against these three conditions: the overcommit setting, the `ulimit -d` value of the account that launches Claude Code, and whether an x64 build is running under Rosetta. The release said Claude Code "may" fail in these cases, so a machine that matches one might still start.